The trigger list for the `claude-api` Agent Skill, Claude's reference for building on the Claude API, has three automatic entries:

- Code imports `anthropic` (Python) or `@anthropic-ai/sdk` (TypeScript/JavaScript).
- You ask Claude to build, debug, or optimize something with the Claude API, an Anthropic SDK, or Managed Agents (beta).
- You add, modify, or tune a model reference or a Claude feature in a file: memory, citations, files, batch, tool use, compaction, adaptive thinking, or prompt caching.

The skill stays inactive for general programming tasks, ML/data-science work, and code that imports other AI SDKs such as OpenAI.